# Decision guide: an occupied OAuth callback port in Claude Code

Use this guide when an OAuth sign-in to a remote MCP server fails in Claude Code with `OAuth callback port <port> is already in use — another process may be holding it`. The port belongs to the local listener that Claude Code starts to receive the sign-in callback.

**Did you fix the port yourself?** Look for a value in the `MCP_OAUTH_CALLBACK_PORT` variable or the `--callback-port` flag. A fixed port is the usual setting for this error, since Claude Code chooses an available port when none is set.

**What is holding it?** Run the command that the message suggests. For port 8080, that is:

```bash
lsof -ti:8080 -sTCP:LISTEN
```

On Windows, the equivalent is:

```text
netstat -ano | findstr :8080
```

**How long does that process need the port?**

| Situation | Action |
| :- | :- |
| You can do without the process | Stop it |
| The process will finish on its own | Wait for it |
| Another program needs the port permanently | Register a different redirect URI with the MCP server, then set its port with `MCP_OAUTH_CALLBACK_PORT` or `--callback-port` |

The permanent case has two parts. The new redirect URI is registered with the server, and its port is given to Claude Code through whichever of the two settings you use.

**What comes last?** Whichever row applies, start the sign-in again afterwards. Selecting the server in `/mcp` is one way to do so.